**Q: During the first real migration, how do we check the new code against the old, and what tends to be hard?**

For weeks 5-8 of its example timeline, the phase covering the first full system migration, Anthropic's Code Modernization Playbook calls for parallel run capabilities. In a parallel run, the modernized code operates alongside the legacy system and the outputs of the two are compared for validation. The playbook also lists challenges to address in this phase: converting binary data formats to structured ones, transforming sequential data into relational data, and reimplementing procedural subroutines as modern services.